**`tool_choice` and the wait tool**

`tool_choice` can force tool use in a Claude Messages API request that has async tools, as long as the model and the thinking setting allow forced tool use. The wait tool, which Claude calls when it has nothing else to do or say until a slow call's result arrives, counts as one of the request's tools. A `tool_choice` of `any` can therefore pick the wait tool, and a `tool_choice` of `tool` can name it.